Lab data can arrive as a vendor's own export, as a plain table or as a PDF, and each case has its own conversion route into the Allotrope format ASM. Vendor-specific formats go to native allotropy parsers, the highest-fidelity option. CSV, Excel and TXT tables go to a flexible fallback parser that maps their columns to ASM fields. PDFs have their tables extracted before flexible parsing is applied. This tiered design is that of instrument-data-to-allotrope, a skill in the Bio-Research plugin of Anthropic's knowledge-work-plugins repository on GitHub, which claims it can convert any instrument data that maps to an Allotrope schema.